**Representative build measurement for Claude Code self-hosted runners**

A representative build is the check for whether the starting CPU and memory values fit a Claude Code self-hosted runner, the process that runs cloud sessions in your network. Run such a build of your repository and measure its peak CPU and memory. Raise any starting value (4 GiB of memory, a 2 CPU request, a 4 CPU limit) that leaves no room for the Claude Code process on top of that peak. The build matters because builds and tests are usually the largest and most variable part of a session's load. Self-hosted environments are in public beta on Team and Enterprise plans.